# A conversation before launch: can every customer share one workspace?

Two engineers at a platform that serves Claude to business customers are planning their rollout of Enterprise Frontier Safeguards (EFS) on Claude Platform.

**Noor:** We have a workspace with EFS on. Could we send everyone through it and retire the other one?

**Teo:** No. EFS isn't available to every customer through us. The eligibility rules we follow at onboarding decide who qualifies, and they also cover how we serve everyone else.

**Noor:** What goes wrong if an ineligible customer uses the EFS workspace?

**Teo:** EFS applies to every request in that workspace, and our bucket holds its safety data. A customer without EFS must never be routed there.

**Noor:** Where do those customers go?

**Teo:** Through the workspace without EFS. That covers anyone ineligible, and anyone who gets neither EFS nor zero data retention from us. Each needs a user profile, so we create one if it's missing. We leave it unmarked, meaning we don't declare the customer eligible, and their requests carry its ID.

**Noor:** We turned Access Transparency on for the whole organization.

**Teo:** Then Anthropic can refuse those requests, because an unmarked profile isn't approved. The same risk exists if it's on for just that workspace. We ask our Anthropic account team how to serve these customers before sending anything.

**Noor:** One eligible customer also serves Claude to its own customers.

**Teo:** It gets two user profiles, and we record which is which. Internal requests use the EFS workspace with a profile onboarded for internal use only. Its customers count together as one customer without EFS, and use the other profile and the workspace without EFS.